# Decision guide: matching a Zoom Video SDK symptom to its first check

The Zoom plugin for Claude, which is partner-built and published in the anthropics/knowledge-work-plugins GitHub repository, contains a Video SDK triage intake reference. It sorts complaints into five symptom buckets, or categories of failure, and some of them come with a lead on where to look.

| Symptom bucket | Lead given by the reference |
|---|---|
| Join fails | Confirm the expiry of the signature/JWT and check for clock skew. |
| Video not rendering, or black self-view | The cause is often browser or device permissions or lifecycle ordering. |
| Audio not starting, or audio route changes | The bucket is listed without a likely cause. |
| Screen share issues | The bucket is listed without a likely cause. |
| Performance, latency or freezing | Browser differences matter. |

Some questions come before the bucket is chosen. Under auth, the reference says to confirm that the signature/JWT is generated server-side. The expiry and clock skew check is the conditional part of that step, and it applies if joins fail.

The session basics are also collected earlier, as values to copy and paste. They are the `topic` / `sessionName`, the `userName` and the SDK version. Two further items depend on the app: the `password` / `sessionPasscode` is requested if one is used, and the UI Toolkit version is requested if applicable. Of these values, the `topic` / `sessionName` carries a firm rule, which is that it must be exactly the same for every person joining the session.